During a handover, a departing administrator mentions that he "flipped the frontier data switch at some point". His replacement, Nadia, wants the actual before and after values instead of a vague recollection.

The Compliance API keeps that record. She calls `GET /v1/compliance/activities`, pages until `has_more` is `false`, and inspects each `ClaudeOrganizationSettingsUpdated` activity, the activity type that lists changed organization settings in an `updates` array. A change to the frontier services data use setting appears as an update with `type` `"frontier_services_data_use_enabled"`. Its `previous_value` and `current_value` are optional booleans or null:

```json
{
  "type": "frontier_services_data_use_enabled",
  "previous_value": false,
  "current_value": true
}
```

Either field can be absent or null, so Nadia should not read a missing value as `false`.